`system.message`, the Claude Managed Agents event that appends system context mid-session, is model-gated. It is supported on Claude Fable 5.2, Claude Mythos 5.2, Claude Fable 5.1, Claude Mythos 5.1, Claude Fable 5, Claude Mythos 5, Claude Opus 4.8 and later, Claude Sonnet 5.5 and later, and Claude Haiku 5.5. Claude Sonnet 5 does not support it. The check applies to the agent's primary model.